The Claude Agent SDK is for building agents that run in a process the developer operates. Its counterpart, Claude Managed Agents, runs agents in infrastructure that Anthropic manages. Both products work above the level of direct Claude API calls, since each provides the agent loop, tool execution, and runtime. The location of the running agent is what sets them apart: the developer's own process with the Agent SDK, and Anthropic's managed infrastructure with Managed Agents.